"We trimmed the instructions and now the reuse discount is gone," a developer at a parking app tells a teammate. The app sorts driver complaints with Claude Haiku 5.5, and the repeated prompt recently shrank from roughly 700 tokens to roughly 400.

The discount came from prompt caching, where prompt content written to a cache is later read at a lower price. On Claude Haiku 5.5 (`claude-haiku-5-5`), the minimum cacheable prompt length is 512 tokens. The 700-token version cleared that bar, and the 400-token version is under it.

For prompts up to 100,000 tokens, this model charges $0.01 per million tokens for a cache read and $0.10 per million for regular input. The team should count with the right tokenizer too: the same text comes to approximately 30 percent more tokens on Claude Haiku 5.5 than on Claude Haiku 4.5.